The 10 workers that the self-hosted Claude Managed Agents Compose stack starts each run one session's sandbox container at a time. A session claims a free worker at the moment it is created, and if it never receives a message, it holds that worker for up to an hour. Once all 10 are occupied, tool calls from any other session wait for a worker, so they look as if they never finish.